Once every tool from a multi-call Claude API response has produced output, a Python application still has to turn those outputs into a written reply. It gathers them in one list, `tool_results`, records Claude's turn and that list in the history, and repeats the request with unchanged `tools`. The history update uses `messages.extend`:

```python
messages.extend(
    [
        {"role": "assistant", "content": response.content},
        {"role": "user", "content": tool_results},  # All results in one message!
    ]
)
final_response = client.messages.create(
    model="claude-opus-5-6", max_tokens=1024, messages=messages, tools=tools
)
print(next(block.text for block in final_response.content if block.type == "text"))
```